A teammate who wants to know what a risk check cost, or wants a flagged session dismissed, may have to ask someone else. In self-hosted Claude Managed Agents, both actions are restricted by role, and so are choosing which agents get reviewed and switching risk detection on or off. All four require the `admin` role. Holders of `developer` or `user` can't do them, though they can run a check of sessions, just as an `admin` can.